**Lines 200 to 250, or everything after line 200**

A memory handler may be asked for a slice of a stored text file instead of the whole thing. The pair `[200, 250]` selects that span, and `[200, -1]` starts at line 200 and continues until the file ends. These pairs arrive in `view_range`, an optional field that applies to text files. It belongs to `view`, the command of the Claude API memory tool that shows the contents of whatever `path` identifies, which can be a directory as well as a file.